**Computing a deadline that falls on an anniversary**

Some corporate filings are due on an anniversary schedule rather than a fixed calendar date, so working out the deadline requires a start date. If that date is missing from the tracker, Anthropic's entity-compliance skill, part of the claude-for-legal corporate-legal plugin, marks the status `unknown` and flags it for confirmation. When the date is present, the due date is calculated from it. The value the skill reads is the entity's `formation_date` in `compliance-tracker.yaml`.

```yaml
            due_basis: "[fixed date / anniversary month / other]"
```